Every Monday, a developer at a podcast-transcript summarizing service copies spending figures into a spreadsheet by hand. She wants a scheduled job to fetch the numbers for the finance dashboard.

Claude Platform on AWS offers the Usage and Cost Analytics API, and two IAM actions authorize it. `aws-external-anthropic:ListAccountUsage` covers `GET /v1/organizations/analytics/usage`, and `aws-external-anthropic:ListAccountCost` covers `GET /v1/organizations/analytics/cost`. A job that reports both usage and cost needs both actions.

Her usual policy template names a workspace ARN as the resource, and that part has to change. Both actions are account-scoped, so specifying a workspace ARN on them has no effect. The statement granting them to the job's role should use `Resource: "*"`.